A server maintenance agent runs shell commands that Claude writes. Its developer worries about a reply that reaches the output limit while requesting a command, and does not want that request executed.

The orchestration-mode example for the Claude API (Python SDK, `claude-opus-5-6`) handles this in its main loop. When a response contains `tool_use` blocks, which are tool call requests, but `stop_reason` is `max_tokens`, none of the calls run. A guard comes first in the dispatch:

```python
match block.name:
    case _ if response.stop_reason == "max_tokens":
        output, is_error = "cut off at max_tokens, so not run", True
    case "bash":
        output, is_error = handle_bash_block(block)
```

Because the guard matches any tool name, it blocks bash commands and the example's Workflow tool, which launches subagents. Each skipped call still gets a `tool_result` reading "cut off at max_tokens, so not run" with `is_error` true. The loop sends those results and calls the API again.